In Claude Code's Manual permission mode, a prompt appears when a file tool tries to read or write a path beyond the starting folder and its subfolders. That prompt is the working directory boundary. It doesn't appear for certain files belonging to Claude Code itself, auto memory files among them, or for reading a folder that was added as an additional directory. It also places no limit on a Bash command once the user approves it, which can write wherever the user account has access. Limiting Bash at the operating system level takes sandboxing.